"Mitigate jailbreaks" is one of the guardrail steps that Anthropic recommends for a Claude support chatbot. A jailbreak here means a user exploiting model vulnerabilities in order to generate inappropriate content. Two methods are named as examples of how to prevent this: harmlessness screens and input validation. The step sits alongside other input and output guardrails for customer service, such as cross-checking information and increasing output consistency.